**I've only seen Solvely used for homework help and those interactive graphs. Does it do anything else?**

Anthropic's case study of Solvely.ai lists three more areas that its Claude-powered learning companion covers. First, it uses Claude to create study guides, flashcards, and quizzes that gamify learning, with playful interactions and immediate feedback in place of passive memorization. Second, it supports writing and research by assisting with research, paper formatting, and proper citations. Third, it offers personalized test preparation that adapts to each student's learning style and knowledge gaps, so that students develop stronger testing strategies and deeper subject mastery.